**A colleague in Toronto and I (I'm in Lisbon) were arguing over who got the Claude iPhone app first. Was it Canada or Europe?**

Europe came first. Anthropic launched Claude.ai and the Claude iOS app in Europe in May 2024, and the Canadian launch of both followed in June 2024. That order and those months were recorded in the evaluation data of the Claude Cookbook's retrieval augmented generation guide, published July 2, 2024, where one test question concerned the sequence of the two launches. The order applies to both products, so Claude.ai also reached Europe in the month before it reached Canada.